A logistics company runs a shipment-tracking assistant on servers whose outbound traffic must pass through a proxy. The developer's first idea is to build a plain `httpx2.Client` with the proxy address and hand it to the Anthropic Python SDK.

The SDK provides its own classes for this job. `DefaultHttpxClient` serves the synchronous `Anthropic` client and `DefaultAsyncHttpxClient` is the async counterpart. Either one goes into the `http_client` argument, which sets the HTTP layer used to call the Claude API. These classes preserve the SDK's default timeouts and connection limits, which is the reason to prefer them over a raw `httpx2.Client`.

```python
from anthropic import Anthropic, DefaultHttpxClient

client = Anthropic(
    http_client=DefaultHttpxClient(proxy="http://my.test.proxy.example.com"),
)
```

A client from the `httpx` package must never be passed. Since version 1.0, `anthropic` is built on `httpx2`, and `httpx` objects are rejected or fail at request time.